Code that Claude runs in the `code_execution` tool may pause for your tool output more than once, and its own result block is withheld until it finishes. Adding a note behind the `tool_result` blocks in any of those replies earns a 400 `invalid_request_error` from the Claude API, with `only tool_result blocks are allowed` in the message. Both behaviors belong to programmatic tool calling, in which the running code rather than Claude directly calls your client tools.